Memory store endpoints in Claude Managed Agents (beta) reject the environment service key, `ANTHROPIC_ENVIRONMENT_KEY`. A self-hosted worker that needs access to a memory store, which Anthropic hosts, must use the per-session `secret` carried by the work item it claimed. In C# and Go the field is written `Secret`. The service key authorizes polling the work queue and submitting results, but it does not open memory stores.